**`self-hosted-runner orchestrator` and proxy authorization**

`self-hosted-runner orchestrator` is the Claude Code subcommand that starts runners in a self-hosted environment (public beta on Team and Enterprise plans). It doesn't accept `--proxy-authorization-command` or `--proxy-authorization-file`, the v2.1.238+ flags that provide a `Proxy-Authorization` header for an egress proxy, and it doesn't accept their environment variables either. Passing them to the subcommand is a configuration that is refused at startup. The flag belongs on each runner the orchestrator starts.